`system.message` is an event in Claude Managed Agents (beta) that appends system-level context to a session between turns. It matters because two parts of the agent's setup are fixed for the session's lifetime: the model configuration, including its `inference_geo` pin (the inference geo setting in the `model` object), and the configured `system` field that holds the system prompt. The event leaves that field unchanged and adds context alongside it.